**Q: Flume's instant quotes are limited to the contiguous US, correct? And what else do I get besides a price?**

Correct. The Flume plugin for Claude, which finds and prices ceramic and porcelain tile and vinyl flooring, gives instant quotes to ZIP codes in the contiguous US. Alongside those quotes, it provides shortlists of products, product specs, and information on where each tile or flooring product can go. A designer choosing between a few porcelain tiles could ask for a shortlist, read the specs for each one, check where each can go, and then request an instant quote to a ZIP code in the contiguous US.